**Q: Since Claude can't make photos, I figured it can't deal with pictures at all. I have a photo of a whiteboard from a meeting. Is it pointless to send it?**

Go ahead and upload it. Claude can view and analyze images that you upload, so you can share the whiteboard photo and ask questions about it.

Creating images and looking at them are separate abilities. Claude doesn't generate photos or illustrations the way image-generation tools do, but that limit applies to producing them and doesn't stop Claude from analyzing a picture you provide. For more on sharing images, see "Uploading files to Claude" in the Claude Help Center.